**The sector command in Anthropic's equity-research plugin: description and argument hint**

The sector slash command belongs to the equity-research vertical plugin in Anthropic's GitHub repository anthropics/financial-services. Vertical plugins in that repository bundle skills, slash commands and data connectors by financial-services vertical. This command is defined in `plugins/vertical-plugins/equity-research/commands/sector.md`, and the header of that file sets two fields, a description and an argument hint:

```
---
description: Create a sector overview report
argument-hint: "[sector or industry]"
---
```

The description states what the command produces, and the hint shows that the expected argument is a sector or industry.